**Q: Our Claude Tag channel rules can only be edited by an Owner, so I figure nobody else can affect which channels get a bundle. Am I missing anything?**

Channel renames. A rule grants its bundle in every matching Slack channel Claude is in, now or later, and anyone who can rename a channel can move it into or out of the pattern. Renaming a channel into a pattern also lets Claude use the bundle's federated connections there, unless the channel includes a guest or is shared outside its workspace.

Keep elevated credentials out of broad patterns, and add a blocked channel pattern for name shapes that should never carry access. A blocked channel stays off-limits whatever rules match it, except in some Enterprise Grid setups.